# Briefing: who is trusted in the openshell-policy threat model

**Subject.** `openshell-policy` is a reference in the anthropics/claude-quickstarts repository for running Claude Managed Agents sessions with their tools in NVIDIA OpenShell sandboxes. Its threat model protects one thing: where a session's tools can send and fetch data over the network.

**Trusted parties, and for what.**

- The policy owner is trusted with what each kind of agent may ever reach. That limit is the ceiling. The design makes no attempt to work out what an agent ought to be allowed in the first place and leaves that decision to a human.
- The operator and the agentpolicy account are trusted with everything on the sandbox host, short of widening a ceiling.
- OpenShell is trusted to enforce the policy it is given and to log what it decided.
- The Managed Agents API is trusted to report a session's agent truthfully.

**Untrusted parties.** The agent is not trusted. Neither is anything the agent reads, nor any process in its sandbox. Whoever can create sessions is trusted only to choose among the environments and agents the operator listed, and no further.

**How the limit on session creators is kept.** A creator who wants a wider profile for a session cannot simply name one, because profiles belong to environments and the operator is the one who maps them. The setting `profiles.<p>.agents` lists which agents may run there.

**Condition to watch.** When `agents` is empty, that list holds nobody back: any agent sent to the environment runs under the environment's profile.